Maya runs a nightly job that starts a Claude agent to repair failing tests, and each run leaves things behind. Her lists of sessions, environments and agents keep growing, and she suspects that finished work still counts against her workspace limits.

Claude Managed Agents handles this with archiving. The API has three resources: an agent (a reusable config of model, system prompt and tools), an environment (a container template) and a session (one run that binds the two). Archiving any of them marks it as finished. It tears down any live container, stops the resource from counting against workspace quotas, and hides it from default list views.

In the Python SDK the calls sit under the beta namespace:

```python
client.beta.sessions.archive(session.id)
client.beta.environments.archive(env.id)
client.beta.agents.archive(agent.id)
```

An `archive()` call made immediately after streaming a session can return a 400, so Maya waits until the session's status stops reading `running`.